**The connection created for a Claude Tag authorization server**

An authorization server connection is what Claude Tag creates in the chosen bundle once the server is connected, with your API hosts listed under **Allowed hosts**. Agent Proxy, which performs the token exchange outside Claude's sandbox, attaches the access token to Claude's requests to those hosts as an `Authorization: Bearer` header. A given token endpoint can be connected just once in an organization, in a single bundle, and the connection takes effect wherever that bundle applies.